The `HTTPS_PROXY` variable, set for both the setup component and the tunnel client of a Claude Enterprise MCP tunnel stack, holds the address of your network's forward proxy. Despite the variable's name, its value begins with `http://`:

```
http://proxy.example.corp:3128
```

Leave `HTTP_PROXY` unset. `NO_PROXY` is unnecessary, since the forward proxy is used solely for connections to Anthropic.